Replay Theater, a Claude Code mod in the anthropics/claude-code-playground repository, lets you step through the file edits Claude made in the last turn, one diff per step. Each step displays at most 12 diff lines, and anything beyond that is summarized as "… N more lines". Unchanged lines appear only where they sit next to a change. When a run of unchanged lines is skipped, the pane marks the gap with "⋯".